**`turn.complete` with `$.ui.notify` and a toast fallback**

A `turn.complete` hook in a Claude Code mod can alert the user when the main conversation finishes a turn uninterrupted. The test is `e.agentId === undefined && !e.isAborted`. If no notification with text goes out, a toast is shown.

```javascript
on('turn.complete', ($, e, next) => {
  const fallBack = () => $.ui.toast('Turn finished')
  if (e.agentId === undefined && !e.isAborted) {
    $.ui.notify('Turn finished').then(sent => {
      if (!(sent.isSent && sent.channel !== 'terminal_bell')) fallBack()
    }, fallBack)
  }
  return next(e)
})
```

`next(e)` is returned without awaiting the notification, since the user's `Notification` hooks go first and may be slow.